**On claude.ai I couldn't attach more than 20 pictures. I assume the API stops at 20 as well?**

It goes higher. Twenty is the cap for each message on claude.ai. An API request takes up to 100 images on models with a 200k-token context window and up to 600 images on all other models.

The count isn't always what stops you, though. A request can hit its size limit first: 128 MB on the first-party Claude API, with other platforms setting limits of their own. The number 20 also matters on the API in a different way, because a request with more than 20 images puts every one of its images under a stricter dimension limit.